Workspace geo controls where data is stored at rest on Claude Platform. Inference geo controls something else, namely where model inference runs. The two are easy to confuse because both concern location, but each one governs its own subject: storage for workspace geo and inference for inference geo. Together they form the feature known as data residency.